**How do I build a "Back" link for a session browser?**

*TypeScript app on Claude Managed Agents. Auto-pagination on `client.beta.sessions.list` handles moving ahead nicely, so I assumed there's a reverse switch somewhere.*

There isn't one. Auto-pagination in the Anthropic SDKs follows `next_page` and is forward-only, so going back a page is your code's job. Read the `prev_page` cursor from the current response, keep it, and pass it as the `page` parameter when the user clicks Back. The resulting request looks like this:

```
GET /v1/sessions?page=<prev_page value from the current response>
```

Keep the same `order`, since reusing a cursor with a different one returns 400. Hide the link when `prev_page` is `null`, which marks the first page. Among Claude Managed Agents (beta) endpoints, only `GET /v1/sessions` currently returns `prev_page`.